**Q: I've covered the 403 cases for Claude Tag Slack channel updates. Which not-found and conflict errors should my integration handle too?**

Three more codes are specific to the Claude API's beta Update Slack Channel endpoint, `POST /v1/organizations/claude_tag/slack_channels/{id}`. Two come with HTTP 404 and one with HTTP 409:

| HTTP status | `error.details.error_code` |
| --- | --- |
| 404 | `environment_not_found` |
| 404 | `slack_channel_set_up_environment_not_found` |
| 409 | `slack_channel_set_up_settings_conflict` |

Each code is the value of `error.details.error_code` in the response body. The two 404 codes both end in `environment_not_found`, so compare the full string, because a substring or suffix match would confuse them. General Claude API HTTP errors remain possible alongside these three.